After migrating Claude's Slack configuration to Terraform, a developer at a solar-installation company writes a handoff note: "Someone needs to stop people from editing these settings by hand. Who, and where?"

The setting is Claude Tag read-only mode, and an organization owner turns it on in claude.ai:

1. Open Claude Tag's **Slack** page and select the **Advanced** tab: https://claude.ai/admin-settings/claude-tag/channels/slack?scopeTab=advanced
2. Turn on **API / Terraform read-only mode**.

From then on, claude.ai and Slack refuse most manual changes, such as turning Claude on or off or editing its instructions, with some exceptions. The label can mislead: the mode restricts people, while Terraform and the Claude Tag API keep working. That API is in beta and available only to Claude Enterprise organizations.